Amara's backend service polls agent sessions for a design studio and forwards sign-in requests to the designers who started them. Every request it reads has null where the address should be.

Claude Managed Agents on Amazon Bedrock (beta API) restricts that field. In an `agent.mcp_elicitation` event, where an MCP server asks a person to open a link, the request's `url` is readable only by the person who created the session. Every other caller gets null. Amara's application must read the event while signed in as that designer.

Read that way, `url` is an `https` address of at most 8,192 bytes. Its host is `bedrock-agentcore.{region}.amazonaws.com`, where `{region}` is the AWS Region in the gateway's `gateway_arn`, and it has no port, user name or password. Since every AWS account shares that host, the application should still treat the link as untrusted content from the MCP server.